`active` and `draining` are the External Storage statuses that reflect current or past workspace use of a customer-owned bucket in Enterprise Frontier Safeguards (EFS, in beta). An External Storage is Anthropic's Admin API record of your bucket. With `active`, at least one workspace is set to use the bucket, yet **Active** can display before any objects arrive, so it doesn't prove that data is stored. With `draining`, no workspace uses the bucket now, although at least one did earlier. Keep a draining bucket, along with Anthropic's access to it.